**Q: Before I take this to IT, I want to check something. I heard that agents in Asana come with spending caps and a record of what they did. Is that correct?**

That's correct, according to Asana's Claude Marketplace listing, and there are two more controls. Under what Asana calls built-in governance, every agent gets four things: an identity, scoped permissions, spend limits, and an audit trail. The spend limits are the caps you heard about, and the audit trail is the record. The listing gives the reason for these controls as "so IT, Legal, and Finance can say yes."